Limiting a secret to part of a service is possible in a Claude Tag Bundle, but it has to be asked for. A credential that lists only hosts, such as `storage.googleapis.com`, covers every path. To narrow it, the request that adds the credential also lists the paths that should get it. The host list is the required field `allowed_hosts`, and the path list is the optional field `path_prefixes`. Both are fields of the Claude Tag API, a beta that is open only to Claude Enterprise organizations.